The Microsoft Ads Skills by PaidSync.ai plugin, listed in the Claude marketplace, has two ways of working. It can use the Microsoft Advertising reports that a user already has, or it can run live through the PaidSync connector bundled with it. That connector connects to mcp.paidsync.ai. The listing says the skills ask the user for approval before any change is made.